A freelance bookkeeper has written a skill for reformatting client invoices and wants two different things from testing. On one day she wants to know why her draft lost to a rival version. On another she wants to understand how it behaved over many repeated runs.

Both needs are served by one agent in the skill-creator plugin, defined in `agents/analyzer.md` in the anthropics/claude-plugins-official repository, which works in two modes. After a blind comparator picks a winner, A or B, the Post-hoc Analyzer reads both skills and both execution transcripts and produces improvement suggestions for the losing skill. When given benchmark results instead, the same analyzer surfaces patterns and anomalies across multiple runs and does not suggest skill improvements.

So the bookkeeper gets fixes from the post-comparison analysis and observations from the benchmark analysis.